A school district's IT specialist is writing a background program that should receive Zoom events with nobody signed in at a browser. His question is how the program proves who it is and where it asks for access.

The WebSockets runbook in the Zoom plugin for Claude puts this first among its checks, under OAuth token generation. The program uses S2S (server-to-server) credentials together with the Zoom account ID, and it requests its access token from this endpoint:

```
https://zoom.us/oauth/token
```

That token expires, so the runbook says to refresh it before expiry. The token matters to everything later: it is attached when the WebSocket connection is opened, and the runbook lists an invalid token among the causes of a refused or closed connection.